At Greg's plumbing business, one technician had an approved sick day, another asked for Friday off but was never answered, and a third scribbled a higher hourly figure on his timesheet. Greg uses Gusto and needs to know what gets paid.

The payroll-prep skill in Anthropic's small-business plugin pulls each input from its own Gusto tool. Leave comes from `list_time_off_requests` for the period with `status: approved`. Every approved day is paid as PTO or sick time and never as worked. A pending request, like the unanswered Friday, is a flag rather than a paid day.

Balances come from `get_time_off_balances`, which the skill's check for PTO beyond the available balance reads against. Rates and classifications come from `list_employees` with each person's compensations. Rates never come from a timesheet, so the scribbled figure does not set the third technician's pay rate.